A platform engineer at a manufacturing company has developers asking for Claude Code sessions that need no local setup. The build systems those sessions must reach exist only on the company's internal network.

Claude Code self-hosted environments are built for cloud sessions that must run inside your network. A cloud session normally executes on Anthropic-managed infrastructure; with a self-hosted environment, Claude runs on your organization's infrastructure instead.

Setup has two parts. The engineer deploys runners, which is available on Team and Enterprise plans. Each developer then starts a cloud session and picks the organization's environment. This differs from Remote Control, where the session runs on the developer's own machine and that computer has to stay on.